Seven fields make up the message that initiates a Zoom RTMS connection in the Zoom plugin's low-level example, published in Anthropic's knowledge-work-plugins repository: `msg_type`, `protocol_version`, `client_id`, `meeting_uuid`, `stream_id`, `signature` and `media_type`. A Video SDK session ID is placed in the same field as a meeting UUID:

```javascript
msg_type: 1,
protocol_version: 1,
meeting_uuid: idValue,          // Works for both meeting_uuid and session_id
```

The example sends this JSON from the signaling WebSocket's `open` handler. It is the handshake request, message type 1.